To make claude.ai and Slack refuse most hand edits to Claude Tag, ask an organization owner to open https://claude.ai/admin-settings/claude-tag/channels/slack?scopeTab=advanced. That address leads to Claude Tag's **Slack** page with the **Advanced** tab selected. There the owner turns on **API / Terraform read-only mode**, which enables Claude Tag read-only mode. This is useful for Claude Enterprise organizations that manage settings through the beta Claude Tag API.